**Q: We run the Claude Office add-ins through Amazon Bedrock. Who controls connectors?**

Your admin does. When Claude for M365 (Claude for Excel, PowerPoint, Word, and Outlook) connects through a third-party platform, the connectors are the MCP servers that your admin configures. That holds for Amazon Bedrock and equally for platforms such as Google Cloud Vertex AI, Microsoft Foundry, or an LLM gateway.

Connectors are the links to external tools that give Claude context beyond the open file or email. People who sign in directly with a Claude account enable them in their Claude settings, but on Bedrock, ask your admin about any tool you need. The feature comparison in "Use Claude for M365 with third-party platforms" shows the current status by connection mode.